A wedding venue manager has a series of follow-ups scheduled for a prospective vendor partner, who answers after the first email. She asks whether the next message will still go out on schedule.

The outreach-composer skill in Anthropic's Small Business plugin says it must not. Any reply stops the sequence, meaning the scheduled series of messages to that prospect, and Claude hands the thread to the owner. An out-of-office reply counts too: it stops the sequence until it expires.

The skill's gotchas file lists a sequence that runs on schedule regardless of replies as the bad approach. Its reason is that nothing says "automated" more clearly than a "just following up" arriving two days after the recipient already answered. In the venue manager's case, the remaining follow-ups halt and the thread is hers to handle.